**Troubleshooting: cannot request higher rate limits in the Claude Console on Claude Platform on AWS**

*Symptom.* An engineer signed in to the Claude Console for a Claude Platform on AWS organization sees current limits on the **Rate limits** page but has no usable **Request higher limits** button.

*Why the limits still show.* Viewing limits bypasses IAM action checks. The button does not, so the visible page says nothing about permission to make a request.

*Check the role.* The Claude Console has two roles, Admin and Developer, and the button requires Admin. Consider what else Admin brings before arranging it: visibility of request metadata on the **Logs** page, and the ability to change settings outside IAM, such as organization and workspace spend limits.

*Check the actions.* `ListAccountRateLimitIncreaseRequests` authorizes seeing the button. `CreateAccountRateLimitIncreaseRequest` authorizes sending the request. Neither has a public API route, so a route-to-action table will not list them.

*Check the resource.* Both actions are account-scoped, and a statement that names a workspace ARN does not grant them. This statement does:

```json
{
  "Effect": "Allow",
  "Action": [
    "aws-external-anthropic:ListAccountRateLimitIncreaseRequests",
    "aws-external-anthropic:CreateAccountRateLimitIncreaseRequest"
  ],
  "Resource": "*"
}
```

*If sign-in itself fails.* Opening the Claude Console from the Claude Platform on AWS service page, through the AWS Console federation flow, requires `AssumeConsole`. That action maps to no route and binds to no workspace ARN, so its statement needs `Resource: "*"` too.

*Where to look in CloudTrail.* Rate limit increase request actions are classified as Management events, the class for control-plane operations.